**Deployment-started sessions have no member attached**

*My script groups the legacy Usage and Cost API's usage report by `account_id`. Sessions launched by our Claude Managed Agents deployment end up in a `null` bucket. Did attribution break?*

Nothing broke; that usage is reported under a different field. Sessions that a deployment starts, along with sessions started with a workspace key, belong to `service_account_id`. The value is the ID of a service account that Anthropic manages, and it looks like `svac_...`. On this usage, `account_id` is `null`, and `api_key_id` is `null` as well, so switching your grouping to the API key won't help. Group the report by `service_account_id` to see the account that these sessions fall under. Managed Agents is in beta.